**Support thread: "Can I hand my middleware list to `with_middleware()`?"**

**Tomasz:** Our TypeScript service creates its Anthropic SDK client with `middleware: [first, second]`. I'm writing a Python job, and I want two extra middleware on just one Claude request, for annotation and logging. Do I pass the same kind of list?

**Ngozi:** Both uses are a good fit. Middleware is the SDK hook that runs your code before a request is sent and after the response is received, and it targets cross-cutting concerns such as request annotation, logging, custom retries, and a fallback model for declined requests. The list, though, belongs to client creation. Five SDKs use it there: `middleware=[first, second]` in Python, `middleware: [first, second]` in TypeScript and Ruby, `'middleware' => [$first, $second]` in PHP, and `Handlers = [first, second]` in C#.

**Tomasz:** And for a single request in Python?

**Ngozi:** Leave the client as it is and call `with_middleware()`, giving each middleware its own argument:

```python
# At client creation: a list
client = Anthropic(middleware=[first, second])

# For one request: separate arguments
client.with_middleware(first, second)
```

Those two lines only contrast the shapes. In real code you would pass the additional functions and chain `.messages.create(...)` onto the result.

**Tomasz:** What comes back from that method?

**Ngozi:** A copy of the client. The middleware already on the client stays at the front, and what you added goes at the end.

**Tomasz:** I usually clean up temporary objects. Should I close it when the request finishes?

**Ngozi:** No. The copy and the original share one HTTP client, so the copy must not be closed.